Mei is writing a utility for an architecture studio that sends sketch files up to Zoom so they can be brought into whiteboards. A colleague also wants to pull an imported file back down later, and Mei needs to know whether that changes the permissions she asks for.

It does, because Zoom's classic OAuth whiteboard file scopes separate download from upload. A scope is a named permission linked to particular APIs. In the reference shipped with the partner-built Zoom plugin for Claude (anthropics/knowledge-work-plugins), `whiteboard_file:write` and `whiteboard_file:write:admin` cover Upload file for whiteboard import. `whiteboard_file:read` and `whiteboard_file:read:admin` cover Download Imported Whiteboard File.

Each of the four lists a single API. Mei's utility needs one of the write scopes for sending files, and her colleague's feature adds one of the read scopes for retrieving them.